**`CLAUDE_CODE_ENABLE_FINE_GRAINED_TOOL_STREAMING`**

`CLAUDE_CODE_ENABLE_FINE_GRAINED_TOOL_STREAMING` is the opt-out for two improvements in Claude Code 2.1.361 (January 6, 2027). On the Claude API, long tool calls began streaming as they're written even where feature flags don't load, such as with telemetry off. On Microsoft Foundry, long file writes, edits and commands began showing progress as Claude writes them. This value turns either off:

```
CLAUDE_CODE_ENABLE_FINE_GRAINED_TOOL_STREAMING=0
```